A credential that can replace the IP allowlist is also a recovery tool in the beta IP allowlist endpoints of the Claude Admin API. After a bad write, it can send a corrected list with `POST /v1/organizations/ip_allowlist`, as long as the request comes from an address that remains on the list. This route exists alongside the settings page in the Claude Console or claude.ai, where admins or owners can make the fix. When both routes fail, contact Anthropic support at https://support.claude.com.